`POST /v1/organizations/spend_limit_increase_requests/{id}/approve` is the Spend Limits API endpoint that approves a Claude Enterprise member's request for a higher spend limit. A single call resolves the request and also writes the per-user override, the limit specific to that member. Prefer it over `POST /v1/organizations/spend_limits` when a request is pending, because the direct write leaves the request open. In the Python SDK:

```python
client = anthropic.Anthropic()

increase_request = client.beta.organization.spend_limits.increase_requests.approve(
    "slir_01AbCdEfGhIjKlMnOpQrSt", amount="75000", suppress_notification=True
)

print(f"status: {increase_request.status}")
```